Your external ID and a permitted source identity are both required of any caller that uses one of the seven IAM roles on a bucket for Enterprise Frontier Safeguards (beta) customer-owned storage on Amazon S3. The source identity has to come from that role's own permitted set. Trust is further limited to Anthropic's AWS organization and to roles in account `804820989669`. The setup file, which holds every full policy, shows the last condition: caller names begin with `anthropic-storage-broker-`, or with `anthropic-review-broker-` for the `review` role.